**I assumed a bad Agent Proxy key always makes the self-hosted Agent Proxy exit with an error. Ours is running, but `/readyz` gives 503. Could the key still be the problem?**

Yes. How a bad key shows up depends on whether the proxy is already on the machine. If `claude self-hosted-agent-proxy run` has to download the proxy, an expired or mistyped key makes it exit with status 78, and so does a version that is no longer supported. If the proxy was downloaded earlier, a refused key appears instead as `/readyz` answering 503. That endpoint is on the proxy's health listener and answers 200 once Anthropic has accepted a heartbeat.